**Q: I chose "Anthropic Console account" when I logged in to Claude Code, so I'm definitely authenticated. Why does publishing an artifact fail with "Artifacts need a claude.ai login"?**

A Console login isn't the kind that artifacts use. Claude Code refuses to publish or read an artifact when the session has no claude.ai login it can use for artifacts, and the "Anthropic Console account" option does not provide claude.ai credentials. One form of the error spells this out:

```text
Artifacts need a claude.ai login. Run /login and select "Claude account with subscription", then retry — the "Anthropic Console account" option does not provide claude.ai credentials.
```

Run `/login`, select **Claude account with subscription**, and retry. If the message names a credential that takes precedence, such as a Console key saved by an earlier `/login`, remove that first.